A wedding photographer's studio assistant saves each conversation so clients can return later. The developer wants to record which tools Claude found and is tempted to store a tidy summary in place of the raw output.

With the Claude API's tool search tool on Claude 4.5 and later models, search results arrive in a `tool_search_tool_result` block:

```json
{
  "type": "tool_search_tool_result",
  "tool_use_id": "srvtoolu_01ABC123",
  "content": {
    "type": "tool_search_tool_search_result",
    "tool_references": [{ "type": "tool_reference", "tool_name": "share_gallery" }]
  }
}
```

`tool_use_id` matches the ID of the search call. The nested `tool_search_tool_search_result` object has a `tool_references` array that lists the discovered tools by `tool_name`, which is what the developer can read for a record. The block itself must stay in the message history as is. A search without matches gives an empty `tool_references` array, not an error.